`TextBlock` and `ThinkingBlock` are two content block dataclasses in the Python Agent SDK. `TextBlock` represents text content and has exactly one field, the string `text`. `ThinkingBlock` represents thinking content, applies to models with thinking capability, and has two string fields, `thinking` and `signature`.

```python
@dataclass
class TextBlock:
    text: str


@dataclass
class ThinkingBlock:
    thinking: str
    signature: str
```